**Claude Code cost figures are in cents, not dollars**

A cost value of 42 in a USD record of the Claude Code Usage Report (Claude API, `GET /v1/organizations/usage_report/claude_code`, beta) stands for 42 cents. The report states costs in minor currency units, so a USD figure is divided by 100 before it is displayed as dollars, and the figure is an estimate. The number is found in `estimated_cost.amount`, and the code of its currency in `estimated_cost.currency`, within each per-model entry of `model_breakdown`.